An internal help contact, once set for a Claude Team or Enterprise organization, appears to members in Settings > Account, where it replaces the Primary Owner's name and email. The contact is the in-house person or team that handles questions about access, seats, and organization-managed features. An organization that has not set one continues to show members the Primary Owner's name and email in that spot.